Finding a skill, adding a connector or managing a plugin in Claude can all be done from one screen, whether the person is working in a web browser or in the Claude desktop app. The screen that brings these tasks together for all three kinds of additions is called the Plugins page, which a claude.com changelog entry announced as it began reaching Team plans.